Knowing only that an application uses Claude on Google Cloud is not enough to pick a TypeScript client, because there are two. The label in parentheses settles it. Claude Models on Google Cloud (Anthropic managed) is reached through a beta client: run `npm install @anthropic-ai/google-cloud-sdk` to get `AnthropicGoogleCloud`. Claude Models on Google Cloud (Google managed) uses another package: run `npm install @anthropic-ai/vertex-sdk` to get `AnthropicVertex`.